Directory sync (SCIM) in Claude for Government was changed in release 2026.10.21.2 so that existing members can move to the organization named by their provisioning rule without signing in first. The move has three side effects for the member: it signs them out, it resets their role, and it resets their seat tier.